**Why can't Claude open the full log of my failed test run?**

*I thought Claude Code always saves long Bash output to a file. My suite failed, and Claude only saw the beginning and end of an excerpt.*

Claude gets a file path only for valid results, such as commands that exit 0. Failures have their own, tighter limit. When a Bash command fails, Claude Code gives Claude up to roughly 10,000 characters inline. If the output is longer, Claude receives a head-and-tail excerpt of about that size, meaning an opening portion and a closing portion, and no file path accompanies it. By comparison, a valid result gets roughly 30,000 characters inline by default.